The maintainer of a music-lesson booking site wants a small Python helper for the support desk. Given one teacher's stored scheduling login, it should print a single word saying whether the login still works. The site's agent runs on Claude Managed Agents, which is in beta, and keeps each teacher's OAuth token as an `mcp_oauth` credential in a vault, the per-user collection of credentials that sessions reference by ID.

The Python SDK has a validation method for this. The credential ID is the first argument, and the vault ID is passed as `vault_id`:

```python
validation = client.beta.vaults.credentials.mcp_oauth_validate(
    credential.id,
    vault_id=vault.id,
)
print(validation.status)  # "valid", "invalid", or "unknown"
```

`validation.status` takes one of three values. `"valid"` says the token works, `"invalid"` calls for the teacher to re-authorize, and `"unknown"` marks a transient error worth retrying after a wait.